A general counsel at a logistics company wants Claude to review what her law firms are billing, but her first attempt involved exporting files by hand from three different systems. She also wants to stay in charge of what Claude can reach.

In Claude Cowork, the answer is connectors, which let Claude work directly with a company's systems. For an outside counsel review, she adds one connector for each tool she wants Claude to use. The suggested set is iManage, NetDocuments and Microsoft 365: the first two hold matter and billing data, and Microsoft 365 receives the finished variance table and talking points. She controls permissions and access, so adding a connector does not take that decision out of her hands.